**Q: Python SDK: how do I rewrite `tool_choice={"type": "tool", "name": "get_weather"}` for Claude Opus 5.6?**

That setting returns a 400 error on Claude Opus 5.6, which doesn't support forced tool use. Change the type to `auto`, turn on strict tool use, and name the tool in the user message. Here `tools` is your existing list of tool definitions:

```python
client.messages.create(
    model="claude-opus-5-6",
    max_tokens=1024,
    tools=[{**tool, "strict": True} for tool in tools],
    tool_choice={"type": "auto"},
    messages=[
        {
            "role": "user",
            "content": "What is the weather in Paris? Use the get_weather tool.",
        }
    ],
)
```

The list comprehension marks every tool strict. In real code, apply it only to custom tools whose `input_schema` fits the JSON Schema limitations. Handle responses without a `tool_use` block, because the model might skip the call.